**A colleague told me Java MCP servers can never log to stdout, period. Mine is served over HTTP. Do I have to rip out my console logging?**

You can keep it. In an HTTP-based Java Model Context Protocol (MCP) server, logging to standard output (stdout) is fine, since it doesn't interfere with HTTP responses. Your colleague's rule is the one for STDIO-based servers. There, writing to stdout corrupts the JSON-RPC messages and breaks the server, which is why `System.out.println()` and `System.out.print()` must never appear in a Java STDIO server. If you later run your code as a STDIO server, the stdout logging has to go, replaced by a logging library that writes to stderr or files.